**Troubleshooting tool behavior in Claude Managed Agents (beta)**

**Symptom: a tool result shows only part of the output, followed by a file path.**
This is the designed handling of large results. Any tool output longer than 100,000 characters (roughly 25,000 tokens) is written to a sandbox file without any action from you. What the model receives is a truncated preview plus the location of the file, and the full text remains available for the model to read at that path.

**Symptom: an agent on Amazon Bedrock cannot use `web_search` or `web_fetch`.**
Managed Agents tools are in beta on three platforms: the Claude API, Amazon Bedrock and Claude Platform on AWS. Bedrock differs in that neither the web fetch tool nor the web search tool is available there. To restore search, let the agent use AWS's Web Search Tool by way of Amazon Bedrock AgentCore Gateway.

**Symptom: tool calls come from scripts, and more than one script touches the shell.**
Check whether the session uses async tools. In such a session the agent invokes its tools from scripts, and several scripts are able to use the shell.

**Symptom: transcripts from finished work are still stored.**
A session is a stateful resource, and its transcript stays until you delete it. Managed Agents is also not eligible for ZDR, with one exception: self-hosted Managed Agents under Legacy ZDR.

**Symptom: it is unclear which beta header applies.**
The header for Claude Managed Agents and its tools is `managed-agents-2026-04-01`.